**Q: Quick way to tell whether my h5ad file holds real counts before running scvi-tools?**

Load it and test whether the main matrix, `adata.X`, contains integers, because scvi-tools needs integer counts. The scvi-tools skill in Anthropic's Bio-Research plugin gives this inspection step in its data preparation reference:

```python
import scanpy as sc
import scvi
import numpy as np

adata = sc.read_h5ad("data.h5ad")

print(f"Shape: {adata.shape}")
print(f"X dtype: {adata.X.dtype}")
print(f"X contains integers: {np.allclose(adata.X.data, adata.X.data.astype(int))}")
print(f"X min: {adata.X.min()}, max: {adata.X.max()}")
```

The `np.allclose` line compares the stored values with their integer-cast versions and prints whether they match. The other lines report the shape, the dtype, and the minimum and maximum of the matrix.